**Referencing a file and running a plugin script on it in one command**

One Claude Code plugin command can both reference a user's file and pass that file to a checker bundled with the plugin. The file path arrives as the first argument, `$1`. Writing `@$1` makes the file reference, and this line executes the script inline:

```markdown
!`node ${CLAUDE_PLUGIN_ROOT}/scripts/quality-check.js $1`
```

In the frontmatter, `argument-hint: [file-path]` names the expected argument and `allowed-tools: Bash(node:*), Read` lists the tools. The prompt then asks for a summary of findings, priority issues, suggested improvements and a score interpretation. Anthropic's plugin-dev command-development skill calls this `commands/analyze.md` example "Simple Plugin Command".